**Q: Surely one "admin" permission handles reading, changing, and looking up plugins for a Claude Tag Bundle?**

No, each task has its own scope. Use an Enterprise Admin API key, store it in `ANTHROPIC_API_KEY`, and give it these three:

| Scope | Purpose |
| --- | --- |
| `read:claude_tag` | Read a Bundle's plugins |
| `write:claude_tag` | Change a Bundle's plugins |
| `read:plugins` | Find your organization's plugin IDs |

You also need to meet the Claude Tag API prerequisites and know the Bundle's ID, which starts with `capp_`. The Claude Tag API is in beta, for Claude Enterprise organizations only. Limit who holds a key with `write:claude_tag`: that scope alone is enough to add a plugin, and added plugins run code in sessions.